**Our developers complain that security controls mostly just block them from using AI. Does Cyera say anything about that problem, or would it be one more wall?**

Cyera addresses this directly on its Claude Marketplace listing, under the heading "Enable Safe AI Adoption at Scale." The claim is that Cyera introduces a comprehensive runtime safety net, and that this net eliminates the friction of restrictive blocks. "Runtime" refers to protection that applies while the AI is operating. The intended result, as Cyera states it, is that teams can innovate rapidly, and the listing names both development teams and business teams as the ones who benefit.